The `build-agent` skill in Anthropic's Small Business plugin caps the interview: it tells Claude to ask three to five questions at most before showing a draft of the new skill. Its reasoning is that an owner who wanted to save two hours a week will not spend forty minutes specifying a skill. It adds that a wrong draft is easier to correct than a blank page, and that the correction produces better information than the question would have.